**Advice for companies planning an agent-first rebuild**

A company preparing to rebuild its product around AI agents has five published lessons to consult. They hold that mental models resist change more than technology does, that small teams are faster when everything shifts at once, that trust matters to adoption as much as capability, that capability requires matching infrastructure, and that a rebuild should build on what already works. The lessons come from monday.com's team, which drew them from its own transformation into an AI-first product, and Anthropic published them on August 20, 2026.